**I'm setting up Claude deployments in Azure for our team to use with Claude Code. There's an "auto-update to latest" choice, which sounds like less maintenance. Should I pick it?**

No. For deployments that Claude Code will use through Microsoft Foundry, select a specific model version when you create them and skip "auto-update to latest."

The broader rule for Claude Code on Microsoft Foundry is to pin a specific model version for every deployment. Choosing the version in Azure is one part of that. The other part happens in your environment: note the name you give each deployment, then set the matching Claude Code variable to it. An Opus deployment's name goes in `ANTHROPIC_DEFAULT_OPUS_MODEL`, a Sonnet deployment's in `ANTHROPIC_DEFAULT_SONNET_MODEL`, and a Haiku deployment's in `ANTHROPIC_DEFAULT_HAIKU_MODEL`.